Text that can be cut short under server load, that cannot be recovered after a reconnect, that reflects only assistant output on a single thread, and that is never stored is suitable for display and not for record keeping. Those four properties describe event deltas in Claude Managed Agents (beta). A client opts in to them with the `event_deltas[]` query parameter to paint a reply on screen as it forms, and takes the final wording from the buffered `agent.message` event instead.